**Recording a required Zoom scope next to the code that uses it**

The Zoom OAuth scope, or API permission string, that a function depends on can be written in a comment directly above it. The partner-built Zoom plugin in Anthropic's knowledge-work-plugins repository recommends this practice in its OAuth scopes-architecture guide. The sample annotation reads "Required scope: meeting:write:admin (Classic) or meeting:write:meeting:admin (Granular)", giving a broad classic option and a narrower granular one. It is attached to a function that creates a meeting for a user, `createMeeting(userId, meetingData)`:

```javascript
/**
 * Create a meeting for a user
 * Required scope: meeting:write:admin (Classic) or meeting:write:meeting:admin (Granular)
 */
async function createMeeting(userId, meetingData) {
  // ...
}
```